**Lab notebook: isolating a Claude prompt cache miss one variable at a time**

*Setup.* An insurance-claims helper on the Claude Messages API shows `cache_read_input_tokens`, the count of tokens retrieved from the prompt cache, at 0 on most calls. Each trial tests a single cause.

*Trial 1: timing.* Cache entries live 5 minutes by default. The logged calls are about a minute apart, well within the lifetime, so expiry is ruled out. The 1-hour duration, offered at additional cost, would matter only if 5 minutes were too short.

*Trial 2: request settings.* Four things should remain consistent between calls: `tool_choice`, image usage, the thinking configuration and `output_config.effort`. Three are constant. Image usage is not, because some claims attach a photo. The presence or absence of images anywhere in the prompt invalidates the cache and requires a new entry, as does a change to `tool_choice`. This explains some misses, but consecutive text-only claims miss as well.

*Trial 3: breakpoint position.* The `cache_control` marker, called the breakpoint, is on the block holding the incoming claim. Cache writes occur only at the breakpoint, and that block differs on every request, so the prefix hash never matches. The policy text ahead of it is stable yet is never found: the lookback, the search for an entry at earlier positions, sees only what earlier requests wrote at their own breakpoints. With the marker moved to the end of the policy text, text-only claims begin to hit.

*Shortcut noted afterwards.* Cache diagnostics has the API compare consecutive requests and report which part of the prompt diverged, handling many such steps automatically. A regular review of hit rates is now scheduled so that the strategy can be adjusted as needed.